Fatima works in VS Code on an isolated VM with `bypassPermissions` mode. Whenever Claude tries to delete the project folder itself, the chat panel refuses, and she would prefer to be asked.

By default, the Claude Code VS Code extension's chat panel denies such a critical-path removal in `bypassPermissions` mode unless a `PermissionRequest` hook allows it. Setting `CLAUDE_CODE_DISABLE_DANGEROUS_RM_TIMEOUT` to `1` makes the panel ask her. For the chat panel, the variable goes under `claudeCode.environmentVariables` in VS Code's own user `settings.json`, not in a Claude Code settings file:

```json
{
  "claudeCode.environmentVariables": [
    { "name": "CLAUDE_CODE_DISABLE_DANGEROUS_RM_TIMEOUT", "value": "1" }
  ]
}
```

She then starts a new conversation. If she later switches to `auto` mode, the same variable has a different effect: the classifier model that reviews actions decides these removals in the chat panel.